Moving credential setup for Claude Managed Agents from the Console to an API call can widen where a secret is substituted. The Console starts a new environment-variable vault credential as header-only. An API create request that leaves the location setting out altogether enables both the header and the body. The field behind this difference is `injection_location`, and an API request that should match the Console's default states it explicitly:

```json
"injection_location": { "header": true, "body": false }
```